**Shared message IDs during multi-tool turns**

The message ID on Claude Agent SDK assistant messages (`message.message.id` in TypeScript, `message.message_id` in Python) is not unique per message. When Claude uses multiple tools in one turn, all assistant messages in that turn have the same ID and usage. Summing code must deduplicate by ID to avoid double-counting.

```typescript
const seen = new Set<string>();
let inputTokens = 0;
// for each assistant message:
if (!seen.has(message.message.id)) {
  seen.add(message.message.id);
  inputTokens += message.message.usage.input_tokens;
}
```